`tool_search_tool_result` is the content block that reports a tool search in a Claude API beta Messages response (`POST /v1/messages`). It has a `tool_use_id` string and a `content` field holding either an error object or a `tool_search_tool_search_result`. The search result lists `tool_references`, an array in which each entry has the type `tool_reference` and a `tool_name` string.

```json
{
  "type": "tool_search_tool_result",
  "tool_use_id": "<tool use id>",
  "content": {
    "type": "tool_search_tool_search_result",
    "tool_references": [
      {"type": "tool_reference", "tool_name": "get_weather"}
    ]
  }
}
```